Installation settings, in the Plugins API for Claude Enterprise organizations, determine who can use an organization-owned plugin. Their endpoints answer `404` when the plugin is member-owned, since such plugins have shares instead. In `/v1/organizations/plugins/{plugin_id}/installation_settings/{target}`, the `{target}` segment has two valid forms: the literal `organization`, meaning the plugin's organization-wide setting, or a group ID starting with `rbac_group_`, meaning that group's setting. Anything else produces `400`. Group IDs are listed by `GET /v1/organizations/rbac_groups`, which takes the `read:rbac_groups` scope.